**Q: Total beginner here. I've never called Claude from code and I don't know how to get it working on Vertex AI. Where do I start learning?**

Start with "Accessing Claude with the API", the first module of the Claude Academy course "Claude with Google Cloud's Vertex AI". It opens with accessing the API and Vertex AI setup, then teaches making a request. After those basics come lessons on multi-turn conversations, system prompts, temperature and response streaming. The last two lessons deal with controlling model output and structured data. A quiz on accessing Claude with the API closes the module, and the course then moves on to prompt evaluation.